An online course platform needs several kinds of lookup: matching quiz questions to lesson text, finding slides by what they show, searching long textbook chapters, and putting search results in a better order. The developer wrote one Python wrapper that sends everything through a single method and wonders whether that covers every job.

It does not. Anthropic has no embedding model of its own, and its embeddings guide covers Voyage AI by MongoDB, which makes both embedding models and rerankers. Embedding models represent content as vectors and come in general-purpose, multimodal, contextualized, and domain-specific kinds. Rerankers order documents by relevance to a query.

Each family has its own method in the `voyageai` Python package. Lesson text goes to a text model such as `voyage-4` through `embed()`. Slides go to `voyage-multimodal-3.5` through `multimodal_embed()`. Chapters go to `voyage-context-4` through `contextualized_embed()`. Result ordering goes to `rerank-3` through `rerank()`.